Nimbus Land is a plugin listed on the Claude marketplace. Its listing describes a deployment workflow that begins with a short request: a user tells Claude "Deploy this to Nimbus Land". According to the listing, Claude then puts the user's artifact, page or project online. The work continues after publishing, since the listing says Claude also checks the deployment, debugs it and configures it.